A restaurant owner records many kinds of activity each week: supplier bills, payments on those bills, bank deposits, counter sales, and the odd credit when a vendor shorts a delivery. Before connecting anything, he wants to know which of these Claude could enter, and whether a mistake could be removed.

Meridian Connector for QuickBooks, a Claude marketplace plugin for QuickBooks Online, lists a creation tool for each of these kinds of transaction. They include `create_bill`, `create_bill_payment`, `create_deposit`, `create_expense`, `create_invoice`, `create_journal_entry`, `create_sales_receipt` and `create_vendor_credit`. By name, the supplier bill matches `create_bill`, paying it matches `create_bill_payment`, and the short-delivery credit matches `create_vendor_credit`. For removing an entry, the connector also has `delete_transaction`. Writing requires that the restaurant's company be connected with read-write access.